A cache breakpoint in a Claude API request marks the point up to which the prompt is cached. Its position matters for latency, because anything dynamic that sits above it reads cold, meaning it is processed without help from the cache. When prompt caching is meant to shorten the wait on a long prompt that every call reads again, the request should lead with its static content and keep changing material, such as the user's latest question, below the breakpoint.